**Pricing on Claude Platform: more than base rates**

Pricing (https://platform.claude.com/docs/en/about-claude/pricing) is the Claude Platform page with the complete price list, and that list includes batch discounts and prompt caching rates. Batch API requests are 50% off. Prompt caching reads are priced as a share of the base input price, and the share depends on the model: it is 2.5% on Claude Fable 5.2, Claude Mythos 5.2, Claude Fable 5.1 and Claude Mythos 5.1, 5% on Claude Opus 5.6, Claude Opus 5.5, Claude Sonnet 5.6 and Claude Sonnet 5.5, and 10% otherwise.